**Q: I've built comps tables for years. What layout does Anthropic's initiating-coverage skill expect for its own?**

Task 5 (Report Assembly) of the initiating-coverage skill, in the anthropics/financial-services repository, gives this expected format for the comparable companies table:

```
Company      Ticker  Mkt Cap  EV/Rev  EV/Rev  EV/EBITDA  EV/EBITDA  P/E   Rev     EBITDA
                     ($B)     LTM     NTM     LTM        NTM        NTM   Growth  Margin
[5-10 peers plus target, then statistical summary]
```

The rows are 5-10 peer companies plus the target company, followed by the statistical summary. The columns are Company, Ticker, Market Cap in billions of dollars, EV/Revenue and EV/EBITDA on both an LTM (last twelve months) and an NTM (next twelve months) basis, P/E on an NTM basis, Revenue Growth and EBITDA Margin.